**Q: We list separate US and EU server addresses for our connector, and the Claude Console gives me no Test sign-in button. Related?**

Yes. A listing with more than one server address can leave the connector missing from the Console or without a test button. Replacing the addresses with a region picker won't help: any form displayed in Claude before connecting (a region picker, a server URL field, or another required field) causes the same problem and also stops the **Continue with Claude** dialog box from appearing.

Other causes in this Sign in with Claude beta are an unpublished listing, a listing that isn't **Verified**, and an **Authentication requirement** other than **Always required**. Your Claude account also needs both the Console Admin role and a role that manages the listing.